An error on every request is what callers of one older Sonnet generation began receiving on October 28, 2025. The cause was retirement: Anthropic retired the Claude Sonnet 3.5 models that day, and no request to them was exempt. A second notice with the same date concerned a different model, Claude Sonnet 3.7, whose deprecation was announced.